**Avoiding mixed-version loading in a Probe SDK upgrade**

JavaScript (JS) from one Zoom Probe SDK release should not be loaded with WebAssembly (WASM) from another. To upgrade safely, both kinds of asset are pinned to the same release and mixed-version loading is prevented. This guidance appears in the Safe Upgrade Checklist of "Probe SDK Versioning and Compatibility", a reference in the partner-built Zoom plugin for Claude, which is found in the anthropics/knowledge-work-plugins repository on GitHub.